A tool that deploys software or makes a payment takes a risky step, and a tool that returns text you don't control brings outside content into the conversation. When either kind of tool delivers its result late on the Claude Messages API, safe handling of its output deserves the most attention. Late delivery of results is what the async tools feature provides, on supported models such as Claude Sonnet 5, so consider output safety before you build with it.